**Q: We built an agent on Claude Platform with a bunch of subagents, and I honestly can't tell which ones are worth keeping. Is there any tooling for that, and can I try it somewhere safe first?**

Anthropic offers a migration kit for this situation. It is meant for agents built in Claude Platform that include multiple subagents, and it helps you see which of them may make sense to fold into the main agent loop. The kit runs a guided workflow in three parts: it identifies your patterns, evaluates alternatives, and verifies the best approach. A demo is included, so you can try the workflow on a mock system before running it on your own agent. Anthropic points to the kit in its October 22, 2026 article "Building agents: When to fold subagents into your main agent loop."